Rental cars, hotels and flights each have a search tool and a booking tool in one Claude marketplace plugin for business travel. Cars use `search_cars` and `book_car`. Hotels use `search_hotels` and `book_hotel`, with `get_hotel_rooms` as a third tool. Flights use `search_flights` and `book_flight`, joined by `query_flights`. These eight tools are listed for the Otto Travel plugin.